**Code review checklist for a Zoom Component View integration**

This checklist draws on the `zoom-meeting-sdk-web-component-view` skill in the partner-built Zoom plugin for Claude (anthropics/knowledge-work-plugins). Component View is the embeddable mode of the Zoom Meeting SDK for Web; Client View is its full-page counterpart.

1. **Startup matches the view.** Component View needs no preloading and takes the language as an init option. The calls `preLoadWasm()` and `i18n.load()` belong to Client View, which uses them for preloading and for language.

2. **Initial dimensions sit in the right place.** The starting video size goes under `customize.video.viewSizes.default` in `client.init()`:

```javascript
await client.init({
  zoomAppRoot: element,
  language: 'en-US',
  customize: {
    video: { viewSizes: { default: { width: 1000, height: 600 } } }
  }
});
```

3. **React listeners are cleaned up.** The skill subscribes inside a `useEffect` with an empty dependency array, returns early when the ref holding the client (`clientRef`) is null, and passes the same handler functions to `off()` in the cleanup. With `handleConnectionChange` and `handleUserAdded` defined earlier in the effect, it ends like this:

```tsx
clientRef.current.on('connection-change', handleConnectionChange);
clientRef.current.on('user-added', handleUserAdded);

return () => {
  clientRef.current?.off('connection-change', handleConnectionChange);
  clientRef.current?.off('user-added', handleUserAdded);
};
```

4. **Join failures are distinguished.** The skill's catch block around `client.join()` switches on `error.reason`, covering `WRONG_MEETING_PASSWORD` (incorrect password), `MEETING_NOT_START` (meeting has not started) and `INVALID_PARAMETERS` (invalid join parameters). Its default case logs `error.message`.

5. **Required features are on the supported list.** The skill lists Audio/Video, Screen Share, Chat, Virtual Background, Breakout Rooms, Cloud Recording, Closed Captions, Live Transcription, Waiting Room, Gallery View, Reactions and Raise Hand as supported in Component View.